**True or false: a self-test on Claude CMEK with Google Cloud KMS**

CMEK stands for customer-managed encryption keys. In this setup, the key lives in Google Cloud KMS and Anthropic is granted access to it. Judge each statement, then read the answer.

**1. Having CMEK turned on for the Anthropic organization is the only organization-level condition.**
False. The Compliance API must also be on, and Anthropic must have approved the organization for Access Transparency.

**2. Any Claude Platform workspace is equally suitable.**
False. The workspace must retain data. A new one is ideal, since data already in a workspace remains under Anthropic's key.

**3. Claude Enterprise customers should review feature changes beforehand.**
True. With CMEK, certain Claude Enterprise features turn off and others change.

**4. Cloud KMS Data Access audit logs are already active in Google Cloud.**
False. They are off by default. Turn on Data Read and Data Write so that Cloud Logging records Anthropic's use of the key.

**5. The key has to be located in `us-east5`.**
False. Every Cloud KMS location is allowed. The locations `us-east5` and `us-central1` are the picks for lowest latency.

**6. A software-protected key is possible.**
True. Leaving `--protection-level=hsm` out of `gcloud kms keys create` gives software protection. HSM protection is nevertheless the option that Anthropic strongly recommends.